To work out a team's monthly Claude API credit, count the seats on the plan when the billing month starts, multiply Standard seats by $20 USD and Premium seats by $100 USD, then add the results. Any total above $500 USD is cut to $500 USD. Five Standard seats plus one Premium seat, for example, yield $200 USD in one shared balance. This is how Claude Team plans pool credits, starting with the first credit a team receives.